An HTTP 421 response while developing against the shopping agent's MCP server in `anthropics/commerce-agents` is what the DNS-rebinding check returns when the `Host` header has not been rewritten to `127.0.0.1:<port>`. The recommended development setup avoids it with an HTTPS tunnel that ends on loopback and performs that header rewrite. The server applying the check is storefront-mcp-server, which listens at `127.0.0.1:8200/mcp` when started as documented.